"For design review" is the phrase that assigns an owner to open questions in a PRD (product requirements document) drafted by Claude Cowork. In a prompt it appears as "flag every open question for design review". Each unresolved item then has a clear next owner instead of sitting in a list that nobody picks up. Before sending the draft, the user should confirm that each flagged question is one they actually left open.